# Troubleshooting: nobody remembers which organization this Claude API key is for

**Situation.** A team finds a Claude API key in a project's configuration and cannot tell which organization it is associated with.

**Fix.** Send a `GET` request to `https://api.anthropic.com/v1/organizations/me`, authenticated with that exact key. This endpoint, Get Current Organization, retrieves information about the organization linked to whichever API key authenticated the request.

**The result names an organization we did not expect.** Check which key the request actually carried. The endpoint reports on the authenticated key, so a different key left in an environment variable such as `ANTHROPIC_API_KEY` produces an answer about that other key's organization.

**We cannot find the endpoint in the Claude API reference.** Look in the beta section, where `GET /v1/organizations/me` is documented under the title Get Current Organization. Its return type is the `BetaOrganization` object.

**We are unsure whether a version header is required.** The endpoint lists `anthropic-version` as an optional header whose value is a string. The reference example includes it as `anthropic-version: 2026-10-21`, so a request modeled on that example carries the header with that value.

**A request to compare against:**

```bash
curl https://api.anthropic.com/v1/organizations/me \
    -H 'anthropic-version: 2026-10-21' \
    -H "Authorization: Bearer $ANTHROPIC_API_KEY"
```